**My manager wants me to speed up our Claude API archive-tagging backfill. No deadline, no user watching. Where do I start: caching, effort, fast mode?**

Start by questioning the goal. Latency optimization shortens a wait, and here nobody is waiting on the result, so it is the wrong workflow. Cost optimization and Batch Processing are the fit for this workload. Fast mode in particular costs more, and the time it saves would help no one. The answer changes if a real deadline appears: a job that must finish sooner is a latency case, handled by running independent tasks concurrently or packing several items per request. If the same codebase also has an interactive path, profile that traffic separately.